With a set of invented inputs in hand, Hiro, a developer at a bike-repair franchise, is pasting each value into his prompt by hand to see how Claude answers. The helper `call_claude_with_template(prompt_template, variables)` in the Claude Cookbook notebook "Generate synthetic test data for your prompt template" automates that with the Anthropic Python SDK. `variables` is a dictionary of placeholder names and values. The helper swaps each `{{var}}` for its value and sends the filled template as a user message with `max_tokens=8000`:

```python
filled_template = prompt_template
for var, value in variables.items():
    filled_template = filled_template.replace(f"{{{{{var}}}}}", value)
response = CLIENT.messages.create(
    max_tokens=8000,
    messages=[{"role": "user", "content": filled_template}],
    model=MODEL_NAME,
)
```

`CLIENT` is `anthropic.Anthropic()` and `MODEL_NAME` is `"claude-sonnet-5-5"`. The function returns the response's text block, which is Claude's answer to that test case.